**Glossary: how Claude Science connects to a lab's tools**

Anthropic calls Claude Science, its beta product for research in Claude, "the workbench where specialized tools work together." It is designed to work with what a lab has already built. These terms describe how.

**Connector.** A link that brings a lab's internal APIs, ELNs (electronic lab notebooks) and bespoke pipelines into the workflow. Once a lab's preferred tool is connected, every future session inherits it automatically.

**Skill.** Any pipeline can be saved as a reusable skill, which later sessions also inherit. Claude Science includes fully sourced indication dossiers, along with a growing set of skills that build the case behind each program.

**Plugin.** The route by which scientific tools, platforms and domain-specific open models can connect to Claude Science.

**Life sciences plugin.** A plugin with analysis skills and tools for genomics, single-cell, proteomics, structural biology, cheminformatics and other fields.

**Scientific databases.** Claude Science can query 60+ of them, so researchers pull what they need without learning each one. It also reads literature.

**Existing scripts.** Python, R and shell workflows that a lab already has. Claude Science can read, run and build on them, with no need to rebuild anything from scratch.

**General AI assistant.** Anthropic's point of contrast. Such assistants can discuss and write about science, Anthropic says, but typically can't run a pipeline, navigate scientific databases, orchestrate cluster jobs or track a previous session. Claude Science manages compute environments, generates interactive artifacts and saves provenance (the record of how a result was made) on every result.